**Q: I closed my terminal last night in the middle of a refactor with Claude Code. Is that conversation gone, and does Claude forget my project rules too?**

You can get the conversation back, and the project rules were never tied to it. Claude Code calls one run of `claude` in a directory, from launch to exit, a session. Every session keeps its own conversation history, so a new launch starts a new conversation. To reopen an earlier session and continue where you left off, type `/resume` (its alias is `/continue`).

Project memory works differently. It lives in `CLAUDE.md` files and persists across sessions, so the conventions written there carry over. When you want to end a session deliberately, `/exit` or its alias `/quit` quits the CLI.